**Which X.509 extensions and curve should the self-made CA have for a Claude Enterprise MCP tunnel's "Your own CA" option?**

The certificate authority (CA) uses an EC key on `secp384r1` with named-curve encoding, SHA-384, and 1825 days of validity. Its subject is `CN=MCP Tunnel CA`, and its extensions are `basicConstraints=critical,CA:TRUE,pathlen:0`, `keyUsage=critical,keyCertSign,cRLSign` and `subjectKeyIdentifier=hash`. With OpenSSL 3, run this in bash or zsh from a new, empty directory:

```bash
(umask 077; openssl req -x509 -newkey ec -pkeyopt ec_paramgen_curve:secp384r1 \
  -pkeyopt ec_param_enc:named_curve -nodes -sha384 -days 1825 -keyout ca.key -out ca.crt \
  -config <(printf '%s\n' '[req]' prompt=no distinguished_name=dn x509_extensions=ca \
    '[dn]' 'CN=MCP Tunnel CA' '[ca]' basicConstraints=critical,CA:TRUE,pathlen:0 \
    keyUsage=critical,keyCertSign,cRLSign subjectKeyIdentifier=hash))
```

You get `ca.key` and `ca.crt`. Use this CA for the one tunnel only, because anyone who can read the namespace's Secrets can read its key once it's deployed.